**Q: I've been handed the job of moving our app from a Claude Opus model to Claude Fable 5.2, and I have one afternoon to read up. What's worth opening?**

Anthropic wrote two guides specifically for this model. Your move is covered by the Claude Fable 5.2 migration guide, which explains what changes when you come from a Claude Opus model; the same guide also serves teams coming from Claude Fable 5.1. The second is Prompting Claude Fable 5.2, a guide to the behavioral differences and prompting patterns that are particular to `claude-fable-5-2`. Use the first to learn what changes in the move, and the second when you review the prompts that your app sends.